`All()` is an iterator on the Go SDK's beta tool runner for the Claude API, used to process each message in the conversation. It sits beside two other methods: `RunToCompletion()` for simple one-shot usage and `NextMessage()` for step-by-step iteration. Streaming has its own pair of names, with `NewToolRunnerStreaming()` building the streaming variant and `AllStreaming()` reading from it. The one-shot call looks like this:

```go
message, err := runner.RunToCompletion(context.Background())
```